How does the team behind Claude Code use Claude Code in its own work? One Code w/ Claude 2026 session took up that question through a joint livestream of day-to-day workflows. Jarred Sumner, who created Bun, appeared in it alongside Boris Cherny, whose role is Head of Claude Code. It can still be viewed as a recording, under the title "Live coding session with Boris Cherny and Jarred Sumner."